**`anthropic_access` and `cmek_preserve` as the accepted leaf types**

`anthropic_access` and `cmek_preserve` are the two Access Transparency event types. A verifier that reads leaf entries of the beta transparency log (Claude Compliance API), for instance out of an entry bundle of consecutive raw entries, rejects a leaf whose `type` is anything else. It likewise rejects an entry that starts with a version byte it does not know. A new event type, a new field, or a changed rule ships under a new version byte, and leaves that already exist are never hashed again.